A real-estate analytics service uploads a fresh listings spreadsheet each night and attaches it to a Claude Managed Agents session. Months in, the developer discovers that all the old uploads still exist. She had assumed they would vanish along with the sessions that used them.

Two files are involved, and they have separate lifetimes. Uploading with `client.beta.files.upload({ file })` in the TypeScript SDK creates the original. Mounting it through the `resources` list of `client.beta.sessions.create()` produces a session-scoped copy with a different `file_id`. That copy is garbage-collected with the session, so her code has no cleanup to do for it.

The original upload stays until she deletes it. When the nightly job no longer needs a spreadsheet, it should call `files.delete(uploaded.id)`, where `uploaded` is the object that the upload call returned. The ID to pass is the original's, not the one in `session.resources[0].file_id`.